`src/agentpolicy/shorthand.py` is the parser in the openshell-policy reference implementation (anthropics/claude-quickstarts) that reads NVIDIA OpenShell's OCSF shorthand, the text form in which OpenShell 0.1.2 logged sandbox events. The shorthand interleaves the supervisor's verdict with text that the sandboxed program chooses: the binary path, the host and the request path. Any consumer that turns it into evidence therefore has to defend against injected text, and this parser does so. The project's `ISSUES.md` notes that structured fields, ideally the event's full OCSF JSON, would remove the need.